**I figured that once Anthropic loses access to our bucket, everything in it is frozen as is. True?**

Only partly. For a customer-owned Amazon S3 bucket used with Enterprise Frontier Safeguards (EFS, in beta), you end Anthropic's access by removing the bucket's IAM roles with whichever tool created them: CloudFormation, Terraform, or your own tooling. After that, the contents follow two different rules. Sealed Safety Data stays in the bucket until you delete it. Transcripts and Safety Cases, in a bucket that holds them, keep expiring under the bucket's lifecycle rules until you change those rules.

Removing the roles is the last step. Detach the bucket from each workspace, keep it while it drains, and let the delete of its External Storage (Anthropic's record of the bucket) finish first.